The `k12-lesson-plan-creation` skill for Claude for Teachers uses letter labels when a teacher asks for leveled or tiered student materials. Under its output contract the versions are named Group A, Group B and Group C. Group A is below grade level, Group B is at grade level and Group C is above grade level. Any wording that describes the levels stays in the teacher-facing documents and is kept off the pages that students receive.